Anthropic's content moderation use-case guide covers two related uses of Claude: content filtering and general content moderation. For both, it supplies techniques and best practices. It is an in-depth production guide, and it appears on Claude Platform alongside four others, which cover ticket routing, customer support agents, legal summarization, and commerce agents.